# Change ticket: retire an Amazon S3 bucket used for EFS

**Summary.** The team wants to stop using the Amazon S3 bucket attached to a Claude Platform workspace as customer-owned storage for Enterprise Frontier Safeguards (EFS, beta), and to end Anthropic's access to it.

**Background.** Anthropic reaches an S3 bucket through roles that the customer created in its own cloud account. For comparison, a Google Cloud Storage bucket relies on custom roles and grants to Anthropic's accounts, and there the grants are what open access. This ticket concerns the S3 roles.

**Proposed approach, rejected.** The first draft said to delete the roles and close the ticket. The customer is permitted to remove Anthropic's access, but the supported way is the "Stop using your bucket" procedure, with its steps carried out in the order given. The same requirement applies to Google Cloud Storage buckets.

**Risk.** EFS requires customer-owned storage for Sealed Safety Data, the category made up of prompts, responses, and model reasoning encrypted in Anthropic's format. Once access is gone, requests in the affected workspace may be refused until it is restored. Applications that depend on this workspace should be told before the change starts.

**Verification.** Each time Anthropic assumes one of the customer's roles, the account's logs record it. The reviewer will check AWS CloudTrail for those entries before the change and again afterward.

**Rollback.** If the workspace turns out to be needed and its requests are being refused, restore Anthropic's access to the bucket.